Two colleagues disagree about their music-festival planner, written with the Python SDK. One says that Claude looks up stage times for several bands at once, and the other believes it goes band by band. Neither has a number.

Parallel tool use, where one response holds several `tool_use` blocks, can be measured from the Message objects that `client.messages.create` returns. Keep the messages with at least one tool call, count their calls, and divide:

```python
messages = []  # Message objects from client.messages.create across the run

tool_call_messages = [
    msg for msg in messages if any(block.type == "tool_use" for block in msg.content)
]
total_tool_calls = sum(
    len([block for block in msg.content if block.type == "tool_use"])
    for msg in tool_call_messages
)
avg_tools_per_message = (
    total_tool_calls / len(tool_call_messages) if tool_call_messages else 0.0
)
print(f"Average tools per message: {avg_tools_per_message}")
```

Text-only replies stay out of the denominator, and a run with no tool calls yields 0.0. An average above 1.0 shows that parallel calls are working. Exactly 1.0 means one call in every tool-using reply.